A trivia-night company has Claude Managed Agents write question packs, with an outcome grader checking the results and an OAuth login to an MCP server stored in a vault. The host's dashboard marks packs "approved" too early, and nobody notices when the stored login stops renewing.

Two webhooks are involved. `session.outcome_evaluation_ended` fires when the grader finishes one iteration, so it is not a final approval; fetch the session for current state. `vault_credential.refresh_failed` reports that an MCP OAuth vault credential failed to refresh. With the Python SDK (`show_progress` and `alert_oncall` are app code):

```python
event = client.beta.webhooks.unwrap(
    request.get_data(as_text=True),
    headers=dict(request.headers),
)
data = event.data
match data.type:
    case "session.outcome_evaluation_ended":
        show_progress(client.beta.sessions.retrieve(data.session_id))
    case "vault_credential.refresh_failed":
        alert_oncall(data.vault_credential_id)
```

Subscribe to both types in the Console first, since earlier events are never backfilled.